A finished Google Drive connection is easy to recognize in claude.ai: Google Drive is listed among your connectors, with no **Connect** button. Getting there takes a Google sign-in in which you grant the permissions requested. That sign-in starts from the Google Drive page, where the button may read **Add**, **Connect**, or **Connect to Claude**. You open that page by selecting **Google Drive** in the Connectors directory (claude.ai/customize/connectors). Members on Team or Enterprise plans won't see Google Drive in their connector list until an Owner has added it.